**Why must the server make the Claude call?**

For certain organizations, a single-page app cannot talk to the Claude API from the user's browser. The page has to hand its request to a back end that the organization runs, and that back end calls the API. The cause is that the Claude API refuses cross-origin (CORS) requests from these organizations, and the organizations affected are the ones with a zero data retention (Legacy ZDR) arrangement.